**Drawing a saved floor layout in `daily-production-report`**

The `daily-production-report` skill of the Claude for Manufacturing plugin draws its floor view once a layout is on file, meaning the plant profile has a `### Floor layout - <site>` section. The drawing takes its values from the figures block, the list of numbers computed in code for that run, under the instruction "Compute nothing new." A mapping nobody has confirmed appears as a neutral outline without a figure. Where there is no data, the view shows grey and never 0%. Where data exists but OEE (overall equipment effectiveness) cannot be computed, it shows grey *OEE N/A* along with the reason.